**Should I set `resource` in Claude Desktop's gateway OIDC settings to get the right audience on the token? We might use Entra ID.**

With Entra ID, no: leave it unset, because there the scopes decide the audience. In Claude Desktop on third-party (3P), the `resource` attribute of `inferenceGatewayOidc` sets the access-token audience of the gateway or proxy, given as an https URL or an AD FS relying-party identifier.

Two conditions apply. Use it only with `bearerTokenType` set to `access_token`, and only if your identity provider supports RFC 8707. Plan changes with users in mind, since they must sign in again after the value changes. The `inferenceGatewayOidc` key itself is deprecated in favor of `inferenceIdpOidc` but keeps working, with no end date set.